**Q: Am I right that skill-creator's full testing workflow, baselines and grading included, works in Cowork?**

Yes. According to the skill-creator skill in the anthropics/claude-plugins-official repository, Cowork has subagents, so the main workflow all works there. That includes spawning test cases in parallel, running baselines and grading. This sets Cowork apart from Claude.ai, which has no subagents and where Claude is told to run test cases one at a time without baselines.

The skill allows one fallback in Cowork. If Claude runs into severe problems with timeouts, it's OK to run the test prompts in series rather than in parallel.